A developer building a warehouse shift planner wonders how Anthropic's authorization server will tell his servers from an impostor. The identifier of his registered app is public, so anyone could copy it into a request.

In Linked billing, the beta Claude API feature that lets customers pay through their own Claude organization, the proof is a client assertion. This is a short-lived JWT that the developer's identity provider issues to the back end. The back end sends it to `auth.claude.com`, and it shows that the request comes from the OAuth app.

To put this in place, an Admin opens the app's **Client authentication** tab in the Claude Console, selects the identity provider, sets which tokens match, and saves. The provider then issues assertions to the planner's back end.